Checking progress against a plan, generating options, saving a working state, condensing a session, onboarding a new user, and passing work between agents are six separate jobs, and one Claude marketplace plugin assigns a skill to each. In that order, the skills are `audit-progress`, `brainstorm`, `checkpoint`, `distill-session`, `get-started`, and `handoff-work`. All six come with XMemo, the memory plugin for Claude.